**Why the starting model differs between setups**

Lucía uses Claude Code at work and also on a side project at home. She notices that the two setups don't start on the same model, though she never chose one in either place, and she wonders whether something is broken.

Nothing needs repairing. The default model in Claude Code, meaning the one in use before you pick another, depends on two things: how you signed in and your organization's settings. Lucía signs in with a Claude Enterprise seat at the office and with an API key at home, so her defaults can differ.

To see what a given session is using, she runs `/model`. The same command lists the models available to that account and lets her switch if the default doesn't suit the task at hand.